An insurance-claims triage tool was moved to a current Claude model, and the eval score hardly changed. The team's long prompt has grown over years of patches, and they now wonder whether the upgrade was worth doing.

The prompt is the thing to examine. A prompt audit, meaning a review that finds and fixes dated content, can matter more than the model upgrade. In one measured Claude migration with a heavily dated, extended prompt, the upgrade alone barely moved accuracy, while auditing that same prompt recovered more than ten times the gap. A milder arm of the same migration, with only lightly planted cruft, measured a gap of ~2×. The multiple therefore scales with how dated the prompt is.

The triage team should audit the prompt, rerun their own eval, and only then judge the new model.